**Worked example: porting raw HTTP admin calls to the Anthropic Rust SDK**

A team has a script that sends hand-written requests to organization endpoints and wants to replace each one with a beta method of the Anthropic Rust SDK. Every chain begins with `client.beta().organization()`.

**Service account requests.** `POST /v1/organizations/service_accounts` becomes `.service_accounts().create(ServiceAccountCreateParams)`. The path `/v1/organizations/service_accounts/{service_account_id}` splits by verb: GET becomes `retrieve(ServiceAccountRetrieveParams)` and POST becomes `update(ServiceAccountUpdateParams)`. All three return `BetaServiceAccount`. `GET /v1/organizations/service_accounts` turns into `list(ServiceAccountListParams)`, returning `Page<BetaServiceAccount>`.

**External storage requests.** The translation runs in parallel on `.external_storage()`. A POST to `/v1/organizations/external_storage` is `create(ExternalStorageCreateParams)`, and a GET to that path is `list(ExternalStorageListParams)`, which returns `Page<BetaExternalStorage>`. With `/{external_storage_id}` appended, GET is `retrieve(ExternalStorageRetrieveParams)` and POST is `update(ExternalStorageUpdateParams)`. Create, retrieve and update return `BetaExternalStorage`.

**Federation rule workspace requests.** Here the URL segment `federation_rules` corresponds to two accessors, giving `.federation().rules().workspaces()`. On `/v1/organizations/federation_rules/{federation_rule_id}/workspaces`, GET is `list(WorkspaceListParams)` returning `Page<BetaFederationRuleWorkspace>`, and POST is `add(WorkspaceAddParams)` returning `BetaFederationRuleWorkspace`. A DELETE on that path plus `/{workspace_id}` is `remove(WorkspaceRemoveParams)`, returning `WorkspaceRemoveResponse`.

**Google data control requests.** The path `/v1/organizations/providers/google/projects/{project_number}/data_controls` maps to `.providers().google().projects().data_controls()`. The script's GET becomes `retrieve(DataControlRetrieveParams)` and its POST becomes `update(DataControlUpdateParams)`, which are the only two methods there. The project is identified by `project_number`, and both calls return `BetaGoogleManagedProjectDataControls`.

```rust
// params: DataControlRetrieveParams
client.beta().organization().providers().google().projects().data_controls().retrieve(params).await
```